**Q: My Claude Code plugin has about eight commands and they don't fall into obvious groups. I think one folder is fine. Am I right?**

Yes. The component-patterns reference in the plugin-structure skill of Anthropic's plugin-dev plugin calls this a flat structure: every command file sits in a single `commands/` directory. Its example places `build.md`, `test.md`, `deploy.md`, `review.md` and `docs.md` there side by side.

The reference recommends the flat layout when a plugin has 5-15 commands in total, all commands are at the same abstraction level, and there is no clear categorization. Eight ungrouped commands fit that description, provided they work at a similar level. The listed advantages are that the layout is simple and easy to navigate, needs no configuration, and gives fast discovery.